`GetApplications`, `FindAiMetrics` and `QueryData` are three tool names that appear together in the Claude marketplace. All of them belong to one connector, whose purpose is to let users analyze data from their planning workspace without leaving Claude. The connector that provides this set of three tools is Pigment.